An access token saved by `ant auth login` can be refreshed from the shell when it is already expired or has 2 minutes or less left, and the replacement is saved. Anthropic Ruby SDK users need this because the SDK performs no renewal for that token. A warning that the token couldn't be renewed means repeating `ant auth login`. The command, with its output discarded so the token stays off the terminal and out of logs, is:

```bash
ant auth print-credentials --access-token > /dev/null
```